**How does the Zoom plugin's virtual-agent skill organize its environment variables?**

It sorts them into two groups. The virtual-agent skill belongs to the partner-built Zoom plugin for Claude, which lives in Anthropic's knowledge-work-plugins GitHub repository, and its environment-variables reference has one group called Web Embed Runtime and another called Knowledge Base API Automation.

Web Embed Runtime holds `ZVA_API_KEY`, `ZVA_ENV`, `ZVA_CAMPAIGN_ID` and `ZVA_ENTRY_ID`, which cover the campaign SDK key, the deployment region, and the optional campaign or entry identifiers. Knowledge Base API Automation holds the Server-to-Server OAuth values `ZOOM_ACCOUNT_ID`, `ZOOM_CLIENT_ID`, `ZOOM_CLIENT_SECRET` and `ZOOM_ACCESS_TOKEN`, plus `ZVA_KB_ID` for custom API sync. A short list after the two groups says where to find the keys.